**`gatewayInternalNetworks`**

`gatewayInternalNetworks` is a Claude Code managed setting that lists public IPv4 blocks an organization owns and uses internally, such as a carrier's own address space or a legacy `/8`. With it, `/login` accepts a Claude apps gateway (the self-hosted service between Claude Code and a model provider) inside a listed block when the developer's machine connects from that same block. It requires Claude Code v2.1.268 or later; earlier versions ignore the key and apply the private-address rule. It doesn't make internet exposure safe, because a trusted gateway can push settings that run commands on developer machines.